A catering-quote assistant picks its Claude model from a config file that changes every few months. Nobody chose what should happen when earlier reasoning stops matching the chat history, on the assumption that the platform default would do.

No single default exists. `prefix_mismatch_behavior` controls preserved thinking's prefix check, which tests whether the conversation before a replayed `thinking` block is unchanged, and its defaults differ by model and by surface. Left unset, the check may be merely recorded as `thinking_mismatch_allowed`, and a later request can get a 400 instead.

Set the field explicitly in production: `"error"` makes edits fail loudly, while `"drop_block"` drops the block and needs `adaptive` thinking. Then monitor the 400s or the entries. Entries require the `thinking-binding-controls-2026-08-01` beta; without it the response has no `input_transformations` and drops are silent.